A hospital supplier's IT director has heard that some teams assemble an entire AI agent mostly from written instructions and reference files. Before proposing it, she wants to know whether the approach is common or still early. Andrew Qu, Vercel's Chief of Software, addressed this when Anthropic asked whether teams were starting to build whole agents out of skills. "Internally, yes, though it still feels new," he said. Qu explained that a lot of what Vercel was doing was skill-based, building agents heavier in markdown and resources. About the wider market he was cautious on the present and confident about the future: "I don't think it's a big industry-wide thing yet, but I think it will be." The second half of that statement is Qu's prediction.